**The code execution container in Programmatic Tool Calling**

The code execution container is where Claude's code runs under Programmatic Tool Calling (PTC), the Claude API feature that lets Claude call tools from code it writes. A container has an ID with the prefix `container_` and an expiration timestamp. The Python PTC agent in the November 2025 Claude Cookbook, which used `claude-sonnet-4-6`, logged both values after a response:

```
[Container] ID: container_011CVSAwq5J4vNPi3A4P2Rwh
[Container] Expires at: 2025-11-24 05:41:33.430636+00:00
```